`startToDiagnose` is the Zoom Probe SDK call that returns a final report from the network diagnostic. When that report does not come back within the expected duration, the Zoom plugin's troubleshooting guide in Anthropic's knowledge-work-plugins repository gives three checks: the `probeDuration` and `connectTimeout` values are reasonable, the domain and any optional JS/WASM URLs are reachable, and browser or network policies do not block the probing paths.